**Q: I wrote a generic five-method trait (create, retrieve, update, list, delete) over a Claude Tag bundle's credentials, domains and targets. Targets won't compile. Why?**

Targets lack one of the five. In the Anthropic Rust SDK, the beta resource `client.beta().organization().claude_tag().bundles().targets()` offers `create`, `retrieve`, `list` and `delete`, but it has no `update` method. Its siblings `bundles().credentials()` and `bundles().domains()` each have the full set, including `update`, which is why your trait fits them. Make `update` a separate capability that only credentials and domains implement, and keep bundle targets to the four methods that exist for them.